**I just want to look at my Adaption datasets through Claude, check where they stand and grab the output. What tools does the plugin have for that?**

The Adaption plugin for Claude, which connects Claude to your Adaption account, has five tools for inspecting datasets:

```
list_datasets
get_dataset
get_dataset_status
get_dataset_evaluation
get_dataset_export_links
```

`list_datasets` lists your datasets, and `get_dataset` retrieves one of them. `get_dataset_status` reports a dataset's status, while `get_dataset_evaluation` returns its quality evaluation for review. To take the output elsewhere, `get_dataset_export_links` provides the export links. A prompt such as "List my Adaption datasets" is one way to start.